**Which header is optional when fetching chat messages**

A client that fetches a chat's messages from the Claude Compliance API with `GET /v1/compliance/apps/chats/{claude_chat_id}/messages` has two headers to consider. The one defined as optional is `x-api-key`. The other, which the endpoint lists as a plain string without an optional label, is `anthropic-version`. This endpoint is called Get chat messages.